`kubectl rollout restart` follows the certificate check when you replace your own supplied certificate authority (CA) on a Helm install of a Claude Enterprise MCP tunnel. In each cluster, run it only after verifying that the new CA signed the stored server certificate. Then wait until the rollout ends and the gateway pod list shows no old pod.

```bash
kubectl -n mcp-tunnel rollout restart deployment/mcp-tunnel &&
  kubectl -n mcp-tunnel rollout status deployment/mcp-tunnel
kubectl -n mcp-tunnel get pods -l app.kubernetes.io/component=gateway
```